**Q: I saw "breaking" next to a Telemetry endpoint change for Claude for Government. Did it wipe or invalidate the address we saved months ago?**

It did not. Claude for Government release 2026.09.11.1 made a breaking change to the **Telemetry endpoint** setting on the Config page: the setting began checking its host name more strictly when you save. An address that was already saved stays until the setting is next changed. The stricter check matters the next time someone edits and saves the setting, because the host name is checked at that point. An earlier breaking change, in release 2026.09.02.1, made the same setting refuse an address that products can't use, such as one with a password or a `?` query.